A developer runs a long-lived research assistant for a gardening magazine, and its conversations with Claude grow very long. On the `anthropic` Python SDK 0.x, the code passed an option that kept the history condensed. After upgrading to 1.x, that call breaks.

The option is `compaction_control`. Compaction here means condensing a long conversation, and code that uses `compaction_control` does not work on 1.x. Its replacement is server-side compaction, where that work happens on the server. The developer searches the project for `compaction_control`, removes each use, and moves those calls to server-side compaction.

This is a breaking item in the 0.x to 1.x upgrade, so it has to be done before the assistant runs on the new release. Repeating the search after the edit, then running `pyright` or `mypy` with 1.x installed, checks for leftover uses.